**Removing classifiers from a Claude Approvals policy**

Classifiers are what a rule in a Claude Approvals policy reads, such as `claude/code_review` in a line like this one:

```yaml
    advisory: [claude/code_review]
```

Taking `claude/code_review` and any other classifiers out of the policy files stops the billed runs that the policy starts. The edit has side effects: it can change who has to approve a GitHub pull request, and it normally also stops automatic Code Reviews.